A tech lead at a small software shop drafted a Claude Code slash command that expects new hires to type the system design, the languages and frameworks, and the release approach as three arguments. New hires keep asking what they should type.

The command-development skill in the plugin-dev plugin of anthropics/claude-plugins-official uses these same three decisions as its example of what to ask rather than pass in. Its reasoning is that they require explanation, so the AskUserQuestion tool, whose options each carry a label and a description, works better than arguments:

```markdown
Project name from argument: $1

Now use AskUserQuestion to choose:
- Architecture pattern
- Technology stack
- Deployment strategy

These require explanation, so questions work better than arguments.
```

The lead keeps only the project name as `$1` and moves architecture pattern, technology stack and deployment strategy into questions.